Of the two Anthropic surfaces documented by the `claude-api` Agent Skill, the Messages API is the primary one. The following all belong to it:

- Single requests
- Streaming chat
- Tool use
- Batch processing
- Prompt caching
- Structured outputs

Custom agent loops are built there as well. The other surface in the skill's reference material is Claude Managed Agents (beta), which Anthropic hosts.